At a recruiting firm, each filled role leaves behind a Slack channel, and a weekly job tries to drop those channels from Claude's setup in one call apiece. Many calls return `400`:

```text
id: Claude is on in this channel; set `enabled` to false on the channel and then remove it
```

The job uses the Claude Tag API, a beta offered only to Claude Enterprise organizations, and the code is `slack_channel_enabled`. The API returns it when the channel's own setting or an inherited one turns Claude on, so a channel that nobody configured directly can be refused too.

Each removal needs two steps. The job first sets `enabled` to false on the channel, and then it removes the channel. One exception exists: an organization under a restricted compliance configuration, such as zero data retention, can remove a channel while Claude is on in it.